Cash spent on a deal stops earning interest, and debt raised for the deal starts costing interest. Both effects belong in an accretion/dilution model. When these interest adjustments and the synergies are taxed, the rate should be the acquirer's marginal tax rate. The reminder and the tax rule appear among the important notes of the merger-model skill, part of the investment-banking plugin in Anthropic's anthropics/financial-services repository.